How many cron-driven agents can one organization set up on Claude Platform? The ceiling is 1000, and going beyond it means contacting Anthropic support. A design that creates one hourly monitor per repository, for example, reaches that ceiling at the thousandth repository. The objects being counted are scheduled deployments, part of the Claude Managed Agents beta, each of which starts a new agent session whenever its schedule fires.